To look into possible misuse or see what your Claude traffic has been doing, you need a record of prompts and completions. Anthropic's recommendation is to hold no less than the most recent 30 days of it. On Claude Models on Google Cloud (Google managed), that record can be kept without opening your content to Anthropic or to Google. It comes from the request-response logging service of Google Cloud's Agent Platform.